`content` on a `compaction` block (`Content` in C# and Go) can be empty after a pause. With `pause_after_compaction` set on the beta `compact_20260112` edit, which enables threshold compaction, the Claude Messages API pauses whether or not it produced a summary. Each SDK shows the missing summary its own way:

| Where | Empty value |
| --- | --- |
| JSON | `null` |
| Python | `None` |
| Ruby | `nil` |
| Java | `Optional.empty()` |
| Go | `""` |

On seeing that value, continue with the original messages intact.